After upgrading his inventory server to the newest protocol and deleting the old code paths, Dmitri found that some people using Claude could no longer connect at all. His remote Model Context Protocol (MCP) server now spoke only specification version 2026-07-28.

That version is the right target for elicitation, the MCP feature that lets a server ask the person for input through a form or a link during a tool call. Dropping older versions was the mistake. Some Claude connections use the older `initialize` handshake without asking first, and a server that speaks 2026-07-28 alone can't answer them. Dmitri should restore support for older versions and serve them from the same endpoint as 2026-07-28. On connections that use 2025-11-25 or earlier, his tools shouldn't rely on forms or links in Claude.